Saying something like "continue onboarding" or "where were we with onboarding [entity]?" is how a user returns to an interrupted TRES Finance onboarding. Claude is instructed to remember the last completed step and resume at the next incomplete one. Breaks come up particularly between exporting unidentified addresses (Step 6) and importing contacts (Step 7), since the labeling happens offline. These instructions come from the `tres-onboarding` skill in the TRES Finance plugin for Claude Code.